**Memo to a new teammate: how we provision Managed Agents for our Rust services**

Welcome to the team. Before you wire Managed Agents (a Claude Platform beta) into a service with the Anthropic Rust SDK, please read these three conventions.

First, treat an agent as long-lived infrastructure. An agent is the saved combination of model, system prompt and tools, and it continues to exist between runs. A request handler or scheduled job therefore has no reason to create one. It reads the agent's ID from our configuration and references the agent by that ID.

Second, definitions live in the repository. We describe each agent, and each environment that its sessions run in, as a file under version control, and the `ant apply` command syncs those files to the platform. Anthropic recommends this route over creating the resources from application code.

Third, there is a fallback for projects that can't use `ant apply`. Put the creation calls in a setup step that is separate from the normal run path, and record what comes back:

```rust
// Setup only. Save both IDs for later runs.
let environment_id = client.beta().environments().create(env_params).await?.id;
let agent_id = client.beta().agents().create(agent_params).await?.id;
```

In that snippet, `env_params` is an `EnvironmentCreateParams` and `agent_params` is an `AgentCreateParams`.

Check one more thing before you start: which client the service uses. If it connects through a cloud platform client, that client has to be `platforms::aws` or `platforms::google_cloud`. No other cloud platform client in the Rust crate carries the Managed Agents methods.